**Since Terraform clears whatever Claude Tag settings I skip, I guess I must declare `reply_mode` on every channel too?**

That isn't needed to preserve it. A Claude Tag channel's reply mode, `reply_mode`, keeps its value when your configuration leaves it out.

The clearing behavior of the Anthropic Terraform provider covers five specific settings: `enabled`, `instructions`, `model`, `environment_id` and `guest_policy`. Omit one of those and the apply clears it, the channel inherits it, and the stored value is gone for good. Reply mode isn't on that list. All of this concerns the Claude Tag API, which is in beta and available to Claude Enterprise organizations only.